Marta is a solo developer building a hiking game, and she wants the player to climb a mountain that actually exists. She has been sculpting slopes by hand, and the result doesn't look like the peak she has in mind.

A plugin on the Claude marketplace addresses this goal. It is called 3D Terrain Design for Games, and its listing describes it this way: "Put a real mountain, island or canyon into your game: name it and get its landscape for Unity, Unreal Engine or Godot."

For Marta, the input is the name of the place. According to the listing, she names the mountain and gets its landscape for one of three game engines: Unity, Unreal Engine or Godot. The listing names islands and canyons as well as mountains. To get the plugin, she uses the "Add to Claude" link on its marketplace page.